**Worked example: matching a legacy application's problems to Claude Code's modernization uses**

Suppose a team inherits an old order-processing application. It has no documentation, few tests and an outdated framework. Anthropic's code modernization page names five ways that teams use Claude Code to eliminate technical debt faster: legacy system analysis, systematic transformation, automated testing and validation, security and compliance updates, and documentation generation. Four of the five match this hypothetical team's problems directly.

**Problem: nobody knows where to start.** Legacy system analysis applies here. Anthropic says teams use Claude Code to generate dependency graphs, which show what relies on what, and to identify dead code, meaning code that is no longer used. Refactoring is then prioritized by two criteria, code complexity metrics and business impact.

**Problem: the knowledge lives in a few people's heads.** Under documentation generation, Anthropic describes creating modern documentation from undocumented legacy code, "capturing institutional knowledge before it's lost."

**Problem: the framework is outdated, but orders must keep flowing.** Systematic transformation covers this case. Anthropic's claim is that Claude Code preserves critical business logic while modernizing to current frameworks, so that business continuity is maintained as the codebase changes.

**Problem: changes cannot be checked.** For automated testing and validation, Anthropic says Claude Code can create unit tests for refactored code, identify missing test coverage and help write regression tests. A unit test checks one small piece of code, and a regression test checks that behavior which worked before a change still works after it.